**Which Message Batches call do I need? A guide for Ruby**

The Claude API Ruby SDK groups its Message Batch operations under `client.messages.batches`. A Message Batch is a set of message requests submitted together and processed over a period that can reach 24 hours. Match the need to the call.

**I want to stop a batch.** Use `cancel` with the ID that was stored at creation:

```ruby
client.messages.batches.cancel(batch.id)
```

Code that reads results should allow for `:canceled`, one of the four result types alongside `:succeeded`, `:errored` and `:expired`.

**I want to see my batches.** Use `list` and walk through it with `auto_paging_each`:

```ruby
client.messages.batches.list.auto_paging_each do |batch|
  puts batch.id
end
```

**I want to know whether a batch is finished.** Call `client.messages.batches.retrieve(batch.id)` and compare `processing_status` with the Symbol `:ended`. A String on the right side of that comparison never matches, since the Ruby SDK returns statuses and types as Symbols.

**I need a beta feature in my batch.** Switch from `client.messages.batches` to `client.beta.messages.batches`, and supply `betas:` next to `requests:`.

**I have a `BaseTool` or a `BaseModel` class and want to use it in a batch.** Batch `params` accept neither. Send a hash, and obtain the schema for it by calling `.to_json_schema`.